**Troubleshooting: "Access blocked" when opening the Claude Console from Google Cloud**

**Applies to:** Claude Models on Google Cloud (Anthropic managed).

**Symptom.** You click **Open Claude Console** on the Claude page in the Google Cloud console, and Google displays a page titled "Access blocked". It shows an error code, for example `access_not_configured` or `admin_policy_enforced`. Some people also see a message from their administrator or an option to request access.

**Cause.** To Google, the Claude Console is a third-party app. Your Google Workspace or Cloud Identity administrator manages a setting called **Unconfigured third-party apps**, found in the Google Admin console under **Security > Access and data control > API controls > Settings**. Unless its value is **Allow users to access any third-party apps**, Google can block you at the point where a consent screen would otherwise appear. An administrator who restricts Google services might likewise need to allow the app.

**What does not help.** Trying to get in with an email address is a dead end, since this product's Anthropic organization has no email sign-in. You remain unable to use the Claude Console until the administrator allows it.

**Fix.** The administrator allows the app in the Google Admin console. If you used the option to request access, they open **Security > Access and data control > API controls**, click **Apps pending review**, point to the app, and click **Configure access**. If the app is already under **Configured apps**, they point to it and click **Change access**. Either route continues with the **Scope** and **Access to Google data** choices used for a newly configured app.

**Timing.** Allow up to 24 hours for the change to take effect.